The Jetpost plugin for Claude, described in its marketplace listing as a shared inbox for a user, their team and their AI, has seven listed tools named for applets, components or a UI spec. Three name applets: `add_applet`, `edit_applet` and `get_applet`. Three name components: `add_components`, `get_note_components` and `move_component`. The seventh, `get_ui_spec`, is the one that names a UI spec.